An investment committee member distrusts any valuation that arrives as one number and asks how far it moves if the assumptions are off. The Task 3 workflow of the initiating-coverage skill, from Anthropic's financial-services repository, marks its discounted cash flow (DCF) sensitivity analysis **CRITICAL** and tells Claude to build two two-way tables of price per share.

The first crosses WACC (weighted average cost of capital) with the terminal growth rate. The illustrative version runs WACC from 9.0% to 12.0% and growth from 1.5% to 3.5%, noting a base case of 10.8% and 2.5%, which gives $46.

The second crosses revenue CAGR (compound annual growth rate) with terminal-year EBITDA margin. Its example runs CAGR from 15% to 35% and 2029E margin from 28% to 36%, noting a base case of 25% and 32%, which gives $56.